`anthropic.Anthropic()` in the Python SDK, called with no arguments exactly as for inference, builds a client that can act through an `org:admin` Workload Identity Federation rule on Claude Platform:

```python
client = anthropic.Anthropic()
service_accounts = client.organization.service_accounts.list()
```

The client takes its settings from the federation environment variables, or from explicit constructor arguments. It exchanges the workload's identity token on the first request, then rereads that token and repeats the exchange before the access token expires. The `ant` CLI also performs the exchange for the workload.